The Cloudinary Asset Management MCP Server, which manages images, videos and files in Cloudinary, provides four listing tools and three search tools according to its Claude marketplace page. The listing tools are `list-images`, `list-videos`, `list-files` and `list-tags`. The search tools are `search-assets`, `visual-search-assets` and `search-folders`. Two of the search tools are named for assets and one for folders.